After an afternoon of editing her team's documentation site, Priyanka asks Claude to put the repository back to a clean state. Then she wonders whether some of her unsaved work is about to be thrown away.

Blast Radius, a Claude Code mod in Anthropic's `claude-code-playground` repository, holds the Git commands that discard local edits and reports what they would affect. For `git reset --hard`, the report lists the files with uncommitted changes, taken from `git status --porcelain`, and adds the summary from `git diff --shortstat`. For `git checkout -- .` and `git restore .`, it shows the files with unstaged changes.

If Priyanka spots a page she meant to keep, she presses Cancel, the command is refused, and Claude sees the refusal with its reason. Pressing Proceed runs the command.